**Q: Have a case ID. How do I fetch just that review case from the Claude Compliance API?**

Call the Get Review Case endpoint of the Claude platform's beta Compliance API, with the ID in the path in place of `{case_id}`:

```
GET /v1/compliance/review/cases/{case_id}
```

It reads one review case. The List Review Cases endpoint, `GET /v1/compliance/review/cases`, is a different call: it has no ID in the path and returns the cases of every organization that the API key can reach. Sending a conclusion on a case is different again and uses `POST /v1/compliance/review/cases/{case_id}/respond`. For reading a single known case, Get Review Case is the one to use.